**Adding exceptions and sub-brand rules to a brand skill**

Exception lists, sub-brand variations, accessibility minimums and banned phrasing can all be worked into a brand skill after Claude's initial version exists. In Claude Cowork that initial version counts as a draft, and the time to add these details is after it has passed your own brand review. You do it in conversation, with a prompt such as "Edit the /on-brand skill with my feedback." This step is called hardening the /on-brand skill.